`turn.step` is an event that a person's mod can hook in Claude Code, and the sec-default mod affects what such a hook sees of the model's calls. sec-default remembers each input the model sends so that a person's mod cannot carry the call out before it is allowed. Where a person's mod hooks `turn.step`, the pieces of a call's input reach it together, once sec-default has been told of the call. Until then the mod receives empty pieces.